`limit`, `offset` and `next_offset` are the pagination names in the quality checklist of the mcp-builder skill's Node/TypeScript SDK v2 guide. List tools and search tools in an MCP server should paginate with `limit` / `offset` and return `next_offset`. A companion item concerns size: responses should stay under `CHARACTER_LIMIT`, and the way to stay under it is to return fewer items. Both items sit in the tool-design part of that checklist in the anthropics/skills repository.